A running coach has heard that AI could write his training tips and captions, but every tool he opens expects carefully built instructions, and he has clients at 6 a.m. ChatPlace's team saw this as the second way AI was failing creators, after robotic voice: access. As Anthropic's case study of ChatPlace describes it, the AI tools that could theoretically help required extensive prompt engineering, the skill of writing instructions that get good results from a model, and most creators didn't have time to develop it. CEO Ilia Pankratov, describing the coaches, nutritionists and beauty bloggers ChatPlace serves, said, "Few people understand how to do this well." ChatPlace's content agent, Virale, runs research, scripting and publishing from one chat thread.